Trying a tool by hand, reviewing a recorded run and running commands in a sandbox each have support in Anthropic's macOS demo of Claude computer use. Manual tool testing happens in a FastAPI debug panel. Runs are saved as trajectories under `runs/…`, and a Streamlit viewer displays them. The `bash` and `python` tools run under `sandbox-exec`, whose profile is in `sandbox/`. All three features belong to the computer-use-best-practices quickstart in anthropics/claude-quickstarts.